**My thinking text from Claude Opus 5.6 is an empty string in C#. Is my parsing broken?**

The display default explains it. On Fable 5/5.1/5.2, Mythos 5/5.1/5.2, Opus 4.7+ (which includes Claude Opus 5.6), and Sonnet 5+, thinking display defaults to omitted, which means the thinking text comes back empty. Receiving it is opt-in. With the Anthropic C# SDK, set `Display` on the adaptive thinking config:

```csharp
using Anthropic;
using Anthropic.Models.Messages;

AnthropicClient client = new();

var response = await client.Messages.Create(new MessageCreateParams
{
    Model = "claude-opus-5-6",
    MaxTokens = 16000,
    Thinking = new ThinkingConfigAdaptive { Display = Display.Summarized },
    Messages = [new UserMessageParam { Content = "Solve: 27 * 453" }],
});
```

Then read the `Thinking` property of each `ThinkingBlock` in `response.Content`.